An organization Owner is needed for some of the problems that stop a design system from moving from standalone Claude Design (claude.ai/design) to Claude. Examples are Design systems being off for the organization, or the role of the design system's owner not including design systems. After the Owner fixes the cause, the design system has to be moved again.